**Formatting a two-line note for Claude**

A stored note with two lines goes back to Claude under a header, with each line numbered:

```text
Here's the content of /memories/notes.txt with line numbers:
     1	Hello World
     2	This is line two
```

Counting begins at 1, spaces fill each number out to 6 characters aligned on the right, and a tab precedes the content. At the other extreme, a file above 999,999 lines should produce "File {path} exceeds maximum line limit of 999,999 lines." Both are the recommended results for `view` on a file in the Claude API memory tool.